**The `/model` list in Claude Code shows a raw ID. Can I relabel it?**

*I pinned Sonnet to a particular model ID, and now its row is just that long string.*

Each pinned model has a display-name environment variable for the `/model` picker: `ANTHROPIC_DEFAULT_OPUS_MODEL_NAME`, `ANTHROPIC_DEFAULT_SONNET_MODEL_NAME` and `ANTHROPIC_DEFAULT_HAIKU_MODEL_NAME`. When the variable is not set, the row shows the model's name if Claude Code recognizes the pinned ID, and the pinned ID itself otherwise. A raw string in the row therefore means that Claude Code doesn't recognize your ID. Give it a label alongside the pin:

```json
{
  "env": {
    "ANTHROPIC_DEFAULT_SONNET_MODEL": "<sonnet-model-id>",
    "ANTHROPIC_DEFAULT_SONNET_MODEL_NAME": "Team Sonnet"
  }
}
```

The first variable chooses the ID that the `sonnet` alias resolves to, and the second supplies the name shown in the picker.